**Once I upload my license and selfie for Claude verification, they sit on Anthropic's servers, right?**

They don't. Persona, Anthropic's verification partner, collects and holds the ID and selfie you submit for identity verification on Claude, and those images are not kept on Anthropic's systems. All data passing through and to Persona is encrypted in transit and at rest.

One distinction matters here: not storing the images is different from having no access. Anthropic can view verification records through Persona's platform when needed, for example to review an appeal. It does not copy or store the images itself.